Either the model or the async calls must change when a Claude Messages API request pairs async tools with a model that lacks support for them. Picking a supporting model is one route. Staying on the current model is the other, and it requires giving every async call one final result, as an ordinary call has, and removing the wait tool's entry from `tools`. The mismatch shows up, before Claude is called, as the 400 error `does not support async tools`.